**`organization_id` errors on List Plugins**

The `organization_id` query parameter of List Plugins (`GET /v1/organizations/plugins`), a Claude API endpoint for Claude Enterprise organizations only, names the organization to read and can produce two error codes. A value that is neither a UUID nor an `org_`-prefixed ID returns a 400. A 404 is returned in three cases: the organization is not a child of the key's parent organization, the Plugins API is not available in that organization, or the key may pass only its own organization's ID and another organization was given.